**My Zoom whiteboard link ends in a long number after `/p/`. That number is the ID I pass to the Whiteboard MCP tools, isn't it?**

No, that number is a page/subresource id. For Zoom Whiteboard MCP, the `whiteboard_id` is the URL segment that follows `/wb/db/`, according to the `zoom-mcp/whiteboard` skill in the partner-built Zoom plugin (anthropics/knowledge-work-plugins). Whiteboard URLs have this shape:

```text
.../wb/db/<whiteboard_id>/p/<number>
```

Take the value sitting between `/wb/db/` and `/p/`, and leave out the numeric segment at the end. To check that you have the right one, call the `list_whiteboards` tool, which the skill's read workflow uses to confirm the correct `whiteboard_id` before calling `get_a_whiteboard`.